**Worked example: reading `files.json` from a Compliance API Artifact archive**

An Artifact with several files was downloaded from the Compliance API's Download Code Artifact Content endpoint with `multi_file_format=zip`, and the response was `200`. Its index has this shape, with placeholder values:

```json
{
  "artifact_id": "cart_abc123",
  "version_id": null,
  "title": "<version title>",
  "created_at": null,
  "files": [
    {"original_path": "<path>", "exported_as": "<folder>/files/<path>",
     "sha256": "<hex>", "size_bytes": 2048, "mime_type": "<type>"}
  ],
  "omitted_files": [
    {"original_path": "<path>", "sha256": "<hex>", "size_bytes": 4096, "mime_type": "<type>"}
  ]
}
```

`artifact_id` matches the request, and `version_id` is null. `title` is the version's title, or the version's ID when no title is kept. `created_at` is the publication time in RFC 3339 UTC; the null here means it is unknown.

The `files` entry describes a file that is in the archive. Find it by `exported_as`, since names that could not be saved or opened safely on every operating system are changed from `original_path`. Its `sha256` is lowercase hex and `size_bytes` is measured before compression.

The `omitted_files` entry shows that the `200` did not deliver everything; an archive can leave out some files or all of them. One cause is an Artifact type, which is itself an Artifact holding files shared by everything made from it, such as the app that displays every Slides deck. Those files can be omitted when another organization owns the type (Anthropic owns the built-in ones) or when its access rules are unrecognized by the API. Any other file the version points to in another Artifact can be omitted too. Content kept outside the version's files appears in neither list when it is left out.

Together the two lists cover at most 21,000 files, none over 32 MiB, and sizes in `files` total at most 1 GiB.